Average resolution rates of potentially 80 or 90%, up from 50%, are what one Intercom scientist predicted for AI customer support. The route to that gain, in his forecast, is autonomous handling of complex workflows by Fin, Intercom's Claude-powered agent, which can act for customers on things like processing refunds and managing account changes. The prediction appears in Anthropic's case study on Intercom and comes from Staff Machine Learning Scientist Pedro Tabacof.